Claude Opus 5.6 and Claude Opus 5.5 carry identical fast mode prices: $8 USD per million input tokens and $40 USD per million output tokens. Fast mode, enabled with `speed: "fast"`, runs the same model with up to 2.5x higher output tokens per second. Claude Opus 5, where fast mode is in research preview, is the more expensive of the three, at $10 USD for input and $50 USD for output per million tokens. None of these figures govern Claude Models on Google Cloud (Google managed), because Google Cloud sets fast mode prices there.